Ravi builds internal data tools and has three Claude Code skills: a review, a cleanup and a behavior check. A colleague suggests linking them so each triggers the next. Ravi hesitates, because some days he only wants the cleanup.

His hesitation is a valid reason to hold back. Linking skills this way is called chaining, and Delba de Oliveira's article on Claude Code verification loops says it trades flexibility for automation. Chaining can be skipped when the steps are independent enough that you sometimes want to run one without the others, which describes Ravi's situation.

The article adds a cost warning: chained verification loops can increase token spend. If Ravi later decides a chain is worth it, the advice is to test these loops before deploying them broadly, for example before rolling the chain out to the rest of his team.